**Q: I'm new to this. Do I need to learn some query syntax to get answers out of our Fibery workspace through Claude?**

You don't. With the Fibery plugin for Claude, you ask in plain language, the way you would ask a colleague. The plugin's listing offers sample questions such as "Which customers asked for the features we shipped last month?", "What happened with the Acme deal this week?" and "Who's still waiting on interview feedback?" To answer, Claude searches the workspace's records, documents, comments and activity history. The listing adds that Claude turns the answers worth keeping into live reports.